Before retiring a Claude Enterprise group, consider two side effects on its members. Permissions granted through the group's attached roles go away, and any group spend limit stops applying to those people. Nobody is removed from an organization. Groups provisioned by an identity provider (`source_type: "scim"`) cannot be deleted through the Admin API, and trying returns 400. For a directly created group, a `write:rbac_groups` key sends `DELETE /v1/organizations/rbac_groups/{rbac_group_id}` and receives the group's `id` with `type: "rbac_group_deleted"`.